**`invalid_storage_arn` error code (Claude API, beta)**

`invalid_storage_arn` is an error code that the Claude API's Get External Storage endpoint, `GET /v1/organizations/external_storage/{external_storage_id}`, can return. It comes with HTTP status 400. In the response body, the code is the value of `error.details.error_code`. The endpoint belongs to the beta organization API, and like any Claude API method it can also return the general HTTP errors.